The Claude for Google Workspace add-on, which brings Claude into Google Docs, Sheets, and Slides, is covered by three features on the Enterprise plan. The Compliance API, customer-managed encryption keys, and OpenTelemetry audit export all apply to the add-on too. Anthropic named these three, for Enterprise specifically, when it announced the add-on's public beta on October 6, 2026.